Listing age >18 years old under inclusion criteria and age ≤18 years old under exclusion criteria states one requirement twice. That pairing is the example used to illustrate a general rule: a single criterion should not appear on both the inclusion list and the exclusion list. The rule is among the eligibility guidelines for Sections 5.1 and 5.2 of the NIH/FDA clinical trial protocol template in the clinical-trial-protocol skill, published in the anthropics/healthcare GitHub repository.